Correct numbers paired with missed overall patterns are one thing you might discover when Claude redoes an analysis you once did by hand. To surface findings like that, take a manually analyzed dataset, write prompts requesting the same analysis from Claude, and set its output beside your own results. Whatever tendencies you notice guide the next revision of the prompt. This procedure is the simple evaluation, or eval, that Claude Academy's Claude 101 course recommends for seeing how Claude handles your data.